"The SSH program your organization configured can't be used" is how Claude Desktop's SSH connection test reports a blocked `ssh-keygen`. It applies on Windows or Linux when the app's built-in SSH client is in use and the device blocks the `ssh-keygen` that sits beside the program named by `sshClientPath`. In an SSH remote session, the matching error card is "Ask your IT team to fix the configured SSH program". Open **View details**, find the `ssh-keygen:` line, and allow the program listed there to run.